**`ReadResourceRequest` (`resources/read`) in MCP**

`ReadResourceRequest` is the message a client sends to a server to read a specific resource URI in the Model Context Protocol (MCP) 2026-07-28 schema. It is a JSON-RPC request, meaning a request that expects a response. All four fields are required, including `params`, which must be of type `ReadResourceRequestParams`.

```ts
interface ReadResourceRequest {
  jsonrpc: "2.0";
  id: RequestId;
  method: "resources/read";
  params: ReadResourceRequestParams;
}
```